**Marking an MCP tool as safe to repeat for Claude Code**

Marking a tool as safe to repeat is a step for the developer who builds an MCP server. It lets Claude Code repeat a lost call, meaning one whose connection closed before the server answered. The mark is only for tools that are safe to call twice. A tool whose repeated call would repeat its action, such as creating a second issue, is not a candidate. The related error is `MCP server "<name>" connection closed before the tool call was answered`.